For months, a cookbook publisher's agent converted manuscripts with `pandoc` and never installed a thing. Then the team moved execution onto its own servers, and the same task stopped with a missing-command error.

The difference comes from the two kinds of sandbox in Claude Managed Agents (beta). A `cloud` environment gives the agent an isolated Linux container on Anthropic-managed infrastructure, pre-installed with programming languages, databases and utilities that the agent can use immediately. A self-hosted sandbox runs on your infrastructure with whatever your worker provides. The cloud sandbox's software list and specifications, including `pandoc`, Ubuntu 24.04 LTS and memory of up to 8 GB, apply only to `cloud` environments.

The publisher has two ways forward. It can return to a `cloud` environment, where the tools are ready, or stay self-hosted and provide `pandoc` and every other needed tool on its worker.